Every Sunday, a job at a library-catalog vendor asks Claude to tag new books. This week it failed, although the key is unchanged and weekday traffic works. The log shows:

```
403 permission_error
Your IP address isn't in this organization's allowed range.
```

That status, error type and message are what the Messages API returns when IP allowlisting (beta) is on and a request comes from an address outside the organization's list. Covered Claude API endpoints reject such requests. Here an admin had enabled the list midweek and overlooked the machine that runs the weekly job.

The fix is to find the public address that the job's traffic leaves from and have an admin add it on the Security page of the Claude Console. Changes can take up to 15 minutes to apply. After turning on the allowlist, watch daily and weekly jobs for the same 403.